Tomasz is the only developer at a small language school. He wants to test the instructions his homework helper sends to Claude, but he has spent a week comparing testing products and has measured nothing. He worries that the wrong choice will waste his effort.

He can start without settling that question. The Claude Academy course on Claude with Amazon Bedrock explains that prompt evaluation workflows, which score a prompt objectively, can be assembled in many different ways, and that various open source and paid tools are available. Understanding the core process is what lets a developer start small and scale up.

That core process is to draft a prompt, build a dataset of sample inputs, run them through Claude, score the responses with a grader, then revise the prompt and repeat. Tomasz can implement a simple version now and gradually add more sophisticated evaluation criteria as his needs grow.